On Monday morning, several teams at a retailer find that Claude's agent is gone from their Slack channels. The administrator remembers removing only one agent on Friday, the one that served the whole Slack workspace.

The Claude API's compliance activity feed shows what happened:

```
GET /v1/compliance/activities?activity_types[]=ccr_agent_deleted
```

A `ccr_agent_deleted` activity records that a Claude Code agent was deleted and names it in `agent_id`. Its `cascaded_agent_ids` field lists agents assigned to individual Slack channels that the same request also deleted, because `agent_id` was the agent assigned to their entire Slack workspace. Friday's activity therefore names the missing channel agents, and the list is empty when no such agents were deleted. It is capped at 100 entries, so in a large workspace the administrator should check `cascaded_agent_ids_truncated`, which is true when more agents were deleted than the list shows.